The owner of a small video studio is doing his month-end books. He wants to know how many transcription credits remain, what he has been charged, and whether a client's Portuguese footage can be handled. The Scriptivox plugin for Claude lists tools for account and product questions like these: get_account, get_credits, get_billing_history, get_pricing, get_product_info and get_supported_languages. Judging by the names, get_credits and get_billing_history correspond to his balance and past charges, and get_supported_languages to the language question; the listing states that Scriptivox works in 119 languages. The plugin runs on his own Scriptivox account, and according to the listing, Claude never pays for anything through it.